Rafael publishes a working Model Context Protocol (MCP) server for tracking houseplant watering. One day he sees its `status` has become `"deleted"`, and he suspects it was mistaken for spam because its name resembles another project. He considers resubmitting it under a new name.

The official MCP Registry, currently in preview, has an appeal route for this. Rafael should open an issue on the GitHub repository at https://github.com/modelcontextprotocol/registry and include two things: the name of the server, and why he believes it doesn't meet the criteria for removal. Those criteria cover illegal content, malware, spam and non-functioning servers, so he can explain that his server works and is his own distinct implementation. Resubmitting under another name is risky, since the same server submitted multiple times under different names is an example of spam.